A backend lead is splitting a database migration into a dozen pull requests and wants one page her team can check for status. She wonders whether a project tracked entirely through PRs needs a different setup from any other project.

The project-artifact plugin, at `plugins/project-artifact` in the anthropics/claude-plugins-official repository, generates and publishes a living status page from Claude Code. Its skill includes a file named `swe.md` for software projects whose workstreams are pull requests. Everything in the skill's main file, `SKILL.md`, still applies to her migration. The one real difference from the base template is the X.Y numbering convention, which gives each PR a number such as `1.1` or `2.0` that carries its dependency order. The remainder of `swe.md` explains how to pull PR state, supplies a fragment for per-PR write-ups and lists an optional menu for heavyweight projects.